**The 10 submissions per 24 hours limit and withdrawals**

The 10 submissions per 24 hours limit caps how many submissions can be made to Anthropic's directory in that period. Withdrawn plugin submissions are included in the count. When a developer selects **Withdraw submission** in the developer portal at claude.ai/directory/manage, the never-published plugin leaves their list and drops out of scanning and review, yet it still counts toward the 10.